Priya manages engineering at a small company and is about to welcome three hires in one week. Last time, a newcomer got stuck on setup instructions that no longer matched reality, and nobody fixed them afterward.

Emergent handles this by making the instructions something Claude follows and repairs. Mukund Jha, Emergent's co-founder and CEO, described the practice in Anthropic's "The Claude Code guide for startups" (Michael Segner, August 20, 2026): "on day one, a new hire bootstraps their entire dev setup by pointing Claude at the right markdown file. If Claude hits anything broken or out of date during onboarding, it updates that file."

The method has two parts. The new hire directs Claude to the markdown file that describes the setup, and Claude corrects the file when a step fails or has gone stale. The guide notes that such teams need fast onboarding because they ship fast.